**Q: My series jumps around a lot. Does the statistical-analysis skill in Anthropic's Data Analyst plugin have more than one way to calculate growth, and which fits my case?**

The statistical-analysis skill gives three growth-rate formulas:

```
Simple growth: (current - previous) / previous
CAGR: (ending / beginning) ^ (1 / years) - 1
Log growth: ln(current / previous)  -- better for volatile series
```

Log growth is the one for you, since the skill marks it as better for volatile series. It takes the natural logarithm of the current value divided by the previous value. Simple growth divides the change between two periods by the previous value. CAGR, the compound annual growth rate, divides the ending value by the beginning value, raises the result to the power of one over the number of years, and subtracts one.